# Briefing for buyers: warnings in the bid comparison

**Subject:** what step 12 of the `supplier-quote-request` skill shows, under the supplier-bid contract in Anthropic's claude-for-manufacturing plugin

The comparison keeps weak or incomplete entries on screen and attaches a warning to each. The buyer makes the decision, so these are the markings to read before choosing.

**Tooling inside the piece price.** A bid with `tooling_in_unit_price` set to true is displayed and flagged. Its piece price cannot be compared with that of a bid that quotes tooling separately.

**Expired validity.** When `validity_until` falls before today, the bid is marked expired. It remains visible, but the skill will not recommend it until the supplier restates it. The `quote-build` skill runs a related test later: if `validity_until` precedes the quote's date, it flags the price as expired on the internal sheet.

**Unconfirmed approval.** A supplier at `approval_status: not_confirmed_approved` still has its bid shown. Any recommendation of that bid names the requalification required first. A good bid never upgrades the status.

**Quality clauses left unanswered.** The value `quality_clause_acceptance: not_stated` is displayed as *not stated*. It is never presented as acceptance, and a recommendation that depends on it discloses the dependence.

**No bid at all.** The supplier's row says *no response* and lists the due date with the days elapsed since. The supplier is not dropped from the comparison, and the word "declined" is never applied to it.

These cases affect recommendations differently. Expiry blocks a recommendation until restatement, while unconfirmed approval and unstated clauses add something the recommendation must say.